**`/v1/organizations/telemetry_destinations/{destination_id}`**

This beta Claude API path addresses one telemetry destination, an OpenTelemetry destination registered for the organization, and accepts three methods:

```
GET    /v1/organizations/telemetry_destinations/{destination_id}
POST   /v1/organizations/telemetry_destinations/{destination_id}
DELETE /v1/organizations/telemetry_destinations/{destination_id}
```

`GET` reads the destination's configuration, state and most recent delivery results. `POST` changes its settings, its state, or which workspaces it covers. `DELETE` deletes the destination together with its workspace list.